**Occasional-use guidance in a system prompt**

Formatting rules for a monthly summary need not sit in `system` for every Claude API request that has nothing to do with summaries. They can be held outside the context and brought in on demand, just as tool search holds back tool definitions. For instructions, the mechanism is skills. Run an eval before committing, because text that was once inline may now cost the model turns to fetch.